**Questions and answers: bitmaps and threads in a Zoom Video SDK wrapper**

These answers reflect the C++/CLI wrapper patterns in the Video SDK Windows guide of the partner-built Zoom plugin, in Anthropic's knowledge-work-plugins repository.

*Why does the guide avoid `SetPixel` for YUV-to-RGB conversion?*
Its Pattern 8 uses `LockBits`, which locks bitmap memory for direct access and which the guide says is 100x faster. The bitmap is created as `Format24bppRgb`, and `UnlockBits` is called before it is returned.

```cpp
BitmapData^ data = bitmap->LockBits(rect, ImageLockMode::WriteOnly, 
                                     PixelFormat::Format24bppRgb);
unsigned char* rgbPtr = (unsigned char*)data->Scan0.ToPointer();
int stride = data->Stride;  // May include padding!
```

*How is a pixel's address computed?*
The formula is `rgbPtr + y * stride + x * 3`. Rows advance by the stride rather than by a value derived from the width, since the stride may contain padding.

*Which byte is written first?*
Blue comes first, then green, then red, because BGR is the bitmap's format. Values below 0 become 0 and values above 255 become 255.

```cpp
pixel[0] = (B < 0) ? 0 : (B > 255) ? 255 : B;
pixel[1] = (G < 0) ? 0 : (G > 255) ? 255 : G;
pixel[2] = (R < 0) ? 0 : (R > 255) ? 255 : R;
```

*How does a WPF app display the frame?*
Its `VideoFrameReceived` handler calls `Dispatcher.CheckAccess()`. On false, it runs `Dispatcher.BeginInvoke(new Action(() => image.Source = e.Frame))`. On true, it assigns `image.Source = e.Frame` directly.

*How would a C# developer learn that this check is needed?*
The guide's wrapper checklist tells wrapper authors to expose callbacks as C# events, to document which thread the callbacks fire on, and to document the events' threading requirements.